**Q: Curious one: when Claude in Office asks my permission to do something, is that prompt measured somehow?**

Yes. Claude for M365 sends Anthropic a metric that counts permission prompts shown in the conversation. It gives the height of the add-in's pane and of the conversation in it, each as one of a few ranges of pixels. It also says how much of the prompt's heading and buttons is in view, how the buttons are laid out, and whether the prompt is of a more sensitive kind.

A more sensitive prompt shows a tool's input, carries a security warning, or lists a destructive or security-flagged operation or a search of the mailbox. All of these are fixed values, never the prompt's text. No other metric and no usage event carries the heights.